C2PA Content Credentials are signed credentials carried by certain files that you download through the Files API on the Claude API. They apply to supported image, video, and audio files that Claude produces with the code execution tool, and files created by skills are included. The credential is present on such a file when you download it.